**`id` or `rbac_group_id` in the delete response?**

*My logging code reads `id` from the response after deleting an RBAC group. I see `rbac_group_id` in there too. I've been treating `id` as the canonical one. Right?*

It's the other way around. In the `DeletedRBACGroup` object that the Claude API's Delete RBAC Group endpoint returns, `id` is deprecated and `rbac_group_id` is the field to read. Switching won't change what you log, because `id` always carries the same value:

```json
{
  "id": "rbac_group_012rppKaSVsmTo6NqRDXQXNF",
  "rbac_group_id": "rbac_group_012rppKaSVsmTo6NqRDXQXNF",
  "type": "rbac_group_deleted"
}
```

Update the logging code to use `rbac_group_id`. This endpoint belongs to the RBAC (role-based access control) Groups API, which only Claude Enterprise organizations can use.